# Worked example: a session in anthropics/anthropic-cli

Suppose a contributor is working on `ant`, the official CLI for the Claude Platform. She wants to try it with a different version of the Anthropic Go SDK, on which it is built, and also to update the README demo.

She begins by setting up the repository. The bootstrap script comes first and the lint script second, and the two install every required dependency and build the CLI.

```sh
$ ./scripts/bootstrap
$ ./scripts/lint
```

The SDK version she wants is a git tag in a repository, so she uses the form below, with the real repository and tag filled in. A branch or a commit hash would fit in the `version` position equally well.

```sh
$ ./scripts/link github.com/org/repo@version
```

Had she kept a local copy of the SDK, she would have passed its path, in the form `./scripts/link ../path/to/anthropic-go`.

After editing code, she formats it with the repository's script for gofmt, the standard formatter that the project uses. She then runs the tests, which work against a mock server set up from the OpenAPI spec.

```sh
$ ./scripts/format
$ ./scripts/test
```

Her last change is to `.github/demo.tape`, the file from which VHS (github.com/charmbracelet/vhs) records the demo GIF at the top of the README. A change to the tape, or to the examples it shows, is followed by a fresh recording:

```sh
$ ./scripts/record-demo
```